After Yuki added support for signed client authentication to her analytics product's authorization server, an unfamiliar client ID appeared in token requests from Claude. Her allowlist held only the URL of Claude's public Client ID Metadata Document, so automatic sign-ins for customer teams were rejected.

This is expected in Enterprise Managed Auth, which lets Claude Team and Enterprise organizations connect users without a consent screen. When a server uses Claude's Client ID Metadata Document and lists `private_key_jwt` in `token_endpoint_auth_methods_supported`, Claude uses this client ID:

```
https://claude.ai/oauth/mcp-oauth-client-metadata/confidential_client
```

Yuki accepts that ID as well as the public document's URL. She verifies the signed client assertion with the keys at the `jwks_uri` in the `confidential_client` document.

Adding or removing `private_key_jwt` can change the client ID and stop sign-ins with identity provider-issued assertions until administrators update it, so administrators should be told first.